**Keeping two kinds of connector ID apart in a client**

A wrapper around the Connectors API for Claude Enterprise (beta, unavailable with HIPAA readiness enabled) should not funnel every identifier through one variable. Fetching one of the organization's connectors, or its `/rbac_roles` subpath, uses that connector's `id` in `/v1/organizations/connectors/{connector_id}`. Fetching a member request, its requesters, or a block uses a different value, taken from `directory_connector.id` on the request or block. In the `connector_requests` and `connector_request_blocks` paths, that second value fills `{directory_connector_id}`.